A stop-and-report system prompt directs the thoroughness of Claude Sonnet 5.5 at `xhigh` and `max` effort to the task itself:

```text
When the work the user asked for is done and its checks pass, stop and report. Don't start extra rounds of review or hardening on your own, and don't launch reviewer subagents unless the user asked for a review. If you think a deeper review is worth doing, say so at the end.
```

In testing on coding tasks at `max` effort, it stopped reviewer subagent launches and cut session cost by about a third, with no change in quality. Review rounds started by the main agent become less frequent but don't disappear entirely.